A developer comparing options for a board-game price watcher keeps a spreadsheet of Claude Platform tools, with columns for who runs each tool and what is kept afterward. The row for letting Claude click around shop websites is still blank.

That row is the browser use tool, `browser_toolset_20260801`. Under "who runs it", the answer is the developer's application: this is a client-side tool, and Anthropic does not run the browser actions. Under "what is kept", Anthropic does not retain page content beyond standard API handling.

The tool is eligible for zero data retention (ZDR). One condition belongs in the notes column: restrictions apply to Covered Models, so eligibility should be read together with the model the price watcher uses. The application still sends results such as page text and screenshots to the Messages API as `tool_result` blocks.